**Extending the sandbox toolset with a custom build**

Extra tools for Claude Managed Agents (beta) sessions on a Kubernetes cluster come from rebuilding images, since the published sandbox can't install packages at run time. You build two images, not just the sandbox one, from the repository at the release's tag. They go into your own registry as `cma-dispatcher` and `cma-sandbox`, and the tag on each is the Helm chart's version. Any pinned digests need replacing with those of your builds. The last step is setting the `cma-sandboxes` chart's `image.registry` value to your registry.